A senior developer is tired of tools that argue about matters of taste, and she asks what an automated reviewer would actually flag in her team's code. Graphite's AI code reviewer, powered by Claude, focuses on objective bugs and leaves subjective suggestions aside, according to Anthropic's case study on Graphite. The issues it addresses include function parameter ordering errors, copy-paste mistakes, security vulnerabilities, logic inconsistencies and best practice violations. If a teammate passes two arguments to a function in the wrong order, or pastes a block and forgets to change it, that falls within the kinds of problems Graphite's reviewer is meant to catch. A comment that merely reflects a preference falls outside its focus.